A furniture retailer runs a support bot in Go. Each request repeats the same long block of return policies and the same tool definitions for order lookup, and the team wants that unchanging part reused between requests.

Prompt caching on the Claude API fits, and one marker can cover both pieces. In the Anthropic Go SDK, the `System` field of a message request has the type `[]anthropic.TextBlockParam`, a slice of text blocks. Putting `CacheControl` on the last block of that slice caches the tools and the system prompt together.

```go
System: []anthropic.TextBlockParam{
    {Text: toneGuide},
    {
        Text:         returnPolicies,
        CacheControl: anthropic.NewCacheControlEphemeralParam(),
    },
},
```

The marker here sits on `returnPolicies` because that block comes last, so the order-lookup tools are cached along with the system text.